Noor is reviewing a teammate's work before a concert venue's agents start using the stage-scheduling tools. She wants a checklist for the login server entry that stands for the whole agent fleet.

That entry is the Keycloak client for the venue's self-hosted Claude Managed Agents deployment, which signs workload authorization grants. Noor confirms these settings:

* The client ID is something other than the deployment's issuer URL.
* **Client authentication** is on.
* **JWT Authorization Grant** is the client's only flow.
* The identity provider that was added for the deployment is allowed.
* **Signed JWT** is selected on the **Credentials** tab.
* The **Advanced** tab has a **Custom audience mapping** from the provider to the realm's issuer URL, which looks like this:

```
https://keycloak.example.com/realms/tickets
```

The mapping's target is the issuer URL of the realm. The deployment's issuer URL belongs on the identity provider. The **Keys** and **Client scopes** tabs need their own changes too.